**Worked example: a Zoom meeting bot from first build to first video frame**

A developer writes a C++ bot on the Zoom Windows Meeting SDK and consults the quick reference in the troubleshooting checklist of the partner-built Zoom plugin (`anthropics/knowledge-work-plugins`).

**The build fails.** The compiler rejects `uint32_t`, so she places one include directly after another:

```cpp
#include <windows.h>
#include <cstdint>
```

An `AudioType` error goes away once `meeting_audio_interface.h` comes before `meeting_participants_ctrl_interface.h`. A complaint about `YUVRawDataI420` needs `zoom_sdk_raw_data_def.h`. An abstract class error remains until her listener implements every virtual method.

**Authentication times out.** The quick reference's fix is a Windows message loop, so she adds one. The same loop is the listed remedy for callbacks that never fire, together with checking that `SetEvent()` is called first:

```cpp
authService->SetEvent(authListener);
authService->SDKAuth(authContext);  // Now callbacks will work
```

**A result arrives, but it is code 11.** That is `AUTHRET_JWTTOKENWRONG`, and she regenerates the JWT token with the correct app credentials. Had it been code 8, `AUTHRET_OVERTIME`, she would have had two leads: the quick reference says the token expired and a fresh one is needed, whereas the checklist's error table treats it as a timeout to handle by checking the network and retrying.

**The join fails twice.** `MEETING_FAIL_MEETING_NOT_EXIST` signals an invalid meeting number, and she finds hers is short of the required 10-11 digits. `MEETING_FAIL_PASSWORD_ERR` follows, which covers both a wrong password and a missing one; she had supplied none.

**No video frames appear.** After joining, she calls `StartRawRecording()` and `Subscribe()`, the two calls that the quick reference names for this symptom.